**Q: Can someone sanity-check my nesting? For an uploaded PDF in a Claude message I put the file ID, the title and the citations setting all together inside `source`.**

Two of those three need to move out. In a Messages API request, a PDF or text file uploaded through the Claude Files API goes in a `document` content block. Its `source` holds `type: "file"` and the `file_id`. The `title` and `citations` fields belong on the block itself, beside `source`:

```typescript
{
  type: "document",
  source: { type: "file", file_id: uploaded.id },
  title: "Q4 Report",
  citations: { enabled: true },
}
```

In this TypeScript example, `uploaded` is the object returned by `client.files.upload`. Notice that `type` appears twice: `"document"` on the block and `"file"` in the source.